Log output from `mcp-proxy`, the proxy in the tunnel stack, supplies the proof that a Claude Enterprise MCP tunnel deployed with Docker Compose works. After a member asks Claude to use a tool from the tunnel's custom connector, the engineer looks for a `request completed` line for that call. The tunnel works if the line matches the time of the request and its `status`, the MCP server's response, is `200` or `202`.

```bash
docker compose logs --since 2m mcp-proxy | grep "request completed"
```